Months-long recruiting and extensive training of new hires in obsolete programming languages both add to the price of keeping a legacy system as it is. Where those two conditions hold, staying with the status quo often costs more than investing in modernization. That claim is Anthropic's, made in The Code Modernization Playbook, which names trouble hiring and onboarding engineers for legacy technologies as a signal to look for when assessing organizational readiness.